**Decision guide: how month-end-prep presents the close**

The month-end-prep skill in Anthropic's Small Business plugin exports an xlsx workbook and a one-page PDF, and it also delivers the close as a page. To choose the page's form, the skill tells Claude to read the owner's stored `Output preference` in the `## Business context` block. Claude is never to default to a markdown file.

**If the default applies:** render a visual artifact, an HTML page in the house style. It comes in addition to the chat summary and the files and never replaces them. Its parts are:

- stat tiles for revenue, gross margin percent and net income, with month-over-month change as context lines
- a table of reconciliation results
- a status pill on each flag: good for reconciled, warn for missing receipts and uncategorized items, critical for unresolved settlement gaps and duplicates
- one panel for the P&L narrative and another for the open-items checklist

**If the preference is "Best for skill":** use the same visual artifact. The skill's reason is that the close is reviewed on screen before the packet goes to the accountant.

**If the preference is docx or md:** deliver the same content as a DOCX or markdown file.

**If the preference is notion:** create a Notion page through the connector, in a named destination, without overwriting anything.

**If the preference is canva:** create a Canva Doc through the Canva connector. Each run produces a new design named with the date, and tables become lists.

**If Notion or Canva is preferred but not connected:** fall back to the visual artifact and tell the owner that the missing connection is the reason.

Under the docx, md, notion and canva preferences, the packet's xlsx and PDF keep their formats.